**Zoom Video SDK, Linux, worker thread, error 2. Why?**

Error 2 is Internal_Error, and the video-sdk/linux skill in the partner-built Zoom plugin names your situation as a cause: SDK calls made from a background thread return it. The skill's rule is that all Zoom Video SDK for Linux calls must be made on the main thread. When your worker thread needs the SDK to do something, don't call it directly. Use `g_idle_add()` to schedule the call on the GLib main thread, which is the thread running the GLib main loop that the SDK also needs for dispatching events. The skill's `examples/command-channel.md` file covers the command channel with threading.